A senior copywriter is leaving an advertising agency on Friday. Six colleagues use the brand-voice add-on she built and shared with them, and the office manager is collecting rebuild notes in a panic in case it vanishes with her.

Her departure alone doesn't break it. When someone leaves a Claude Team or Enterprise organization, the items they shared keep working for the people they shared them with. The six colleagues can go on using the plugin.

The agency's Owner also gets a way to keep track. In **Organization settings**, the **Inventory** tab of **Plugins & skills**, or the **Plugins** page in the layout with a **Library** group, shows a notice with the number of former members who still share items. Selecting **Review** in that notice lists those former members, and the Owner can stop the sharing from there if it should end.